**I assumed the Claude Cookbook RAG evaluation needs the model's answer to match the reference text closely. My answers tend to be longer and phrased differently. Would they all fail?**

No, that assumption doesn't match how the grading went. In the recorded end-to-end evaluation of the July 2024 Claude Cookbook guide "Retrieval augmented generation", the judge (Claude 3.5 Sonnet) graded on substance rather than wording. It marked a Generated Answer correct when the answer kept the core information of the reference, called the Correct Answer, with no critical omission and no contradiction. Different phrasing was accepted, and so was extra detail. One answer about deploying a model from AWS Marketplace had a more detailed step-by-step breakdown than the reference and still received `<is_correct>true</is_correct>`.